Brewers at a craft brewery can tap on a helper agent to see what it has done with a batch schedule. If they tap early, the log looks complete. If they tap ten minutes in, the log begins mid-task and everything before the tap is missing.

The app runs on Claude Managed Agents (beta header `managed-agents-2026-04-01`), where each agent of a multiagent session works in a session thread. Every thread has an event stream of its own at `/v1/sessions/{session_id}/threads/{thread_id}/stream`. That is a different address from `/v1/sessions/{session_id}/events/stream`, the session-level stream known as the primary thread.

A thread's stream doesn't replay earlier events, which explains the missing beginning: a late connection only receives what comes afterward. The complete history comes from listing the thread's events, which returns all past ones. The log should use the list for what already happened and the stream for what happens next.